**Briefing: why Uber worked on Enterprise Frontier Safeguards**

*Based on statements by Philip Martin, Uber's Chief Information Security Officer, in an interview that Anthropic published on October 13, 2026.*

**Background.** Uber worked with Anthropic's team on Enterprise Frontier Safeguards. Martin said the two companies share "a bone-deep focus on safety," though in very different contexts.

**The two interests.** Anthropic wants to prevent misuse of its frontier models. Uber needs to protect its customer data, its trade secrets and any other proprietary information.

**The balance.** According to Martin, Enterprise Frontier Safeguards let Uber meet both: "the safeguards are in place, but our data is not accessible to Anthropic without our permission."

**What Uber controls.** Martin listed three things:

- its data
- risk mitigation
- the actions it decides to take after a safeguard is triggered

**His view of the design.** When Anthropic's team walked Uber through the design, Martin said, it was clear that Uber's feedback had been heard. "You put us in the driver's seat," he told Anthropic. He also said he thinks the two companies share a responsibility to make sure the models are used safely and effectively in the world.

**Place in Uber's architecture.** Martin described three parts that make up Uber's overall AI security architecture. One is AI Detection and Response (ADR), the real-time agent monitoring product that Uber open-sourced. Another is Enterprise Frontier Safeguards, which he expected to feed into ADR as a data source; he stated this as an expectation. The third is Uber's LLM gateway, which builds a perimeter and controls how AI is used inside the company.